**How often an MCP client should poll a task**

Polling too often can overwhelm a Model Context Protocol server, so a task may come with a suggested interval that clients SHOULD respect. The interval is an integer number of milliseconds, it can be absent, and it MAY change while the task is alive. In the Tasks extension of SEP-2663 (created 2026-04-27), the `Task` object carries it as `pollIntervalMs`:

```typescript
pollIntervalMs?: number;
```

Protocol changes since SEP-2663 was finalized are documented in the current MCP specification.